The working folder in Claude Cowork supplies the context for answering data questions. Put the schema export or dbt models, the metrics library and the data dictionary into one folder, then point Cowork at it. Cowork reads the data model from those files, so its SQL uses your real tables and metric names instead of invented ones. It writes the SQL, the result table and the answer memo back to the same folder.